A dict such as `{'name': 'John Smith', 'demo_requested': True}` is the end product of a raw-schema structured outputs call in Python, in which `claude-opus-5-6` answers according to a JSON schema.

```python
import json
import anthropic

schema = {
    "type": "object",
    "properties": {"name": {"type": "string"}, "demo_requested": {"type": "boolean"}},
    "required": ["name", "demo_requested"],
    "additionalProperties": False,
}
client = anthropic.Anthropic()
response = client.messages.create(
    model="claude-opus-5-6",
    max_tokens=1024,
    messages=[{"role": "user", "content": "John Smith wants to schedule a demo."}],
    output_config={"format": {"type": "json_schema", "schema": schema}},
)
text = next(block.text for block in response.content if block.type == "text")
print(json.loads(text))
```

The code picks the first block whose `type` is `"text"` and parses it. The SDK method that sends the request is `client.messages.create()`.